**The secret is different for every session, so I can't bake it into the image. How does it end up in a file inside the container on our self-hosted Claude Managed Agents server?**

One workable route is standard input. When your code launches a session's container, pipe the work item's secret (the credential that the server accepts for that session alone) to the container's stdin. Inside, the order of steps is:

1. Read the secret from standard input.
2. Write it to a file that only the container's own user can read.
3. Point `ANTHROPIC_WORK_SECRET_FILE` at that file's path.
4. Start the worker with `ant beta:worker run`.

The file has to be written before the worker starts. With the secret delivered this way, the container doesn't get `ANTHROPIC_ENVIRONMENT_KEY`, which would be valid for every session in the environment.